A junior advisor named Tomás has written a message to a client and is hesitating over the send button. He is new to client correspondence and would like the wording looked over while it is still a draft.

The Financial Advisors plugin on the Claude marketplace includes a use called Compliance Check for this moment. Its listing shows the use with one example prompt: "Review this client email for compliance issues before I send it."

The prompt names the item under review, a client email, and says what to look for, compliance issues. It also sets the timing, since the review takes place before the email goes out. Tomás can give his draft to Financial Advisors, which works with Claude and Claude Code, and ask for the review in those same words.